`token_type` identifies the type of token behind a cost item returned by the Claude API's legacy `GET /v1/organizations/cost_report` endpoint. It has five possible values: `"cache_creation.ephemeral_1h_input_tokens"`, `"cache_creation.ephemeral_5m_input_tokens"`, `"cache_read_input_tokens"`, `"output_tokens"` and `"uncached_input_tokens"`. The field is populated only for token costs, and only when the request includes `description` in `group_by[]`. In every other case its value is `null`.